**Q: Set `--health-host 127.0.0.1` on the Claude Code self-hosted orchestrator and now the container keeps restarting. Fix?**

Check your liveness probe. That flag limits `/healthz` and `/metrics` to loopback, which breaks `httpGet` and `tcpSocket` probes of the health port, and Kubernetes restarts a container whose liveness probe fails. Replace them with `exec` probes that request `127.0.0.1` from inside the container:

```yaml
livenessProbe:
  exec:
    command: ["curl", "-fsS", "--noproxy", "*", "127.0.0.1:8080/healthz"]
```

Port `8080` is the `--health-port` default. Your image needs `curl` for this probe to run. Keep `--noproxy "*"`, which makes `curl` ignore proxy variables such as `http_proxy`. Self-hosted environments are in public beta on Team and Enterprise plans.